Twenty is the default page size when listing the members of a Workspace through the Claude API. A caller who wants smaller or larger pages from the List Workspace Members endpoint can request any size from `1` up to `1000` items. The largest allowed page is requested like this:

```
GET /v1/organizations/workspaces/{workspace_id}/members?limit=1000
```

The optional query parameter that controls this page size is `limit`.